**Q: If I point a Claude Code plugin at my own commands folder in plugin.json, that overrides the default `commands/` directory, correct?**

It does not. Anthropic's plugin-structure skill marks this point as important: custom paths supplement the default directories and don't replace them. Components in both the defaults and the custom paths will load. The manifest, `.claude-plugin/plugin.json`, accepts custom component paths through the fields `commands`, `agents`, `hooks` and `mcpServers`:

```json
{
  "name": "plugin-name",
  "commands": "./custom-commands",
  "agents": ["./agents", "./specialized-agents"],
  "hooks": "./config/hooks.json",
  "mcpServers": "./.mcp.json"
}
```

With this manifest, commands in `./custom-commands` load, and so do any in the default `commands/` directory.